**Claude is losing track of the start of the conversation**

Hours into chasing a memory leak with Claude Code, Mei sees the fullness indicator near the top and notices that early details are slipping. She assumes she has used up her allowance and prepares to wait for a reset.

Her problem is a full context window, the maximum text the model can consider at once, which is different from a usage limit. She can fix it immediately with one of two commands:

- `/compact` summarizes the history into a short recap, freeing context so she can keep going.
- `/clear` starts a fresh conversation when the older history is no longer needed. Project memory stays, so `CLAUDE.md` and project files remain available.

Since Mei is mid-task, `/compact` fits. `/clear` cannot be undone, so she would copy out anything important before using it.